Lucía is writing the query side of a Python search tool for a museum's catalog notes. She has an embedding index and a keyword index loaded, and she needs one method that takes a visitor's question and returns a single ordered list.

The hybrid-search `Retriever` class in Claude Academy's "Claude with Amazon Bedrock" course defines that method with this signature:

```python
def search(self, query_text, k=1, k_rrf=60):
```

The defaults are `k=1` and `k_rrf=60`, and 60 is the typical constant in Reciprocal Rank Fusion (RRF), which scores a document by summing 1/(constant + rank) across search systems. The method first gets results from all indexes. It then tracks each document's rank across the systems with `enumerate`:

```python
for idx, results in enumerate(all_results):
    for rank, (doc, _) in enumerate(results):
```

Finally, it applies the RRF formula and returns the merged, sorted results. These lines are an outline, so Lucía fills in the remaining steps herself.